A self-hosted worker in Claude Managed Agents (beta) is the process that claims a session and runs its tools on your host. It finishes with a session in any of three cases: the session ends, you stop the session's work item, or the session stays idle for the worker's idle limit. The idle case leaves the session itself open. Sending a new event, such as a user message, leads the same worker or a different one to claim the session, and that worker downloads the memory stores again.